The tokenizer used by Claude 4.7 and later models is also the one in Claude Haiku 5.5. Compared with Claude Haiku 4.5, it converts identical input text into approximately 30 percent more tokens, with the exact increase depending on the content. The shape of Messages API requests, responses and streaming events is unaffected. The change lands on whatever is measured or budgeted in tokens, so `usage` fields and token counting results come out higher for the same text.